# Questions and Answers: Using the New Relic Connector for Claude

**Is knowledge of NRQL needed?**
No. NRQL is New Relic's query language, and the New Relic connector for Claude accepts it directly from users who want to run their own queries. Users may instead phrase a question in plain language, and Claude turns it into NRQL.

**What can Claude look up?**
Through the connector, Claude finds entities, dashboards and related services. The retrieval tools include `get_entity` and `get_dashboard`, along with `get_distributed_trace_details`, `get_log_statistics`, `get_metric_statistics` and `get_synthetic_check_statistics`.

**Does it cover alerting?**
Yes. Alert policies, open issues and incidents can all be reviewed. Among the listing tools, `list_alert_policies` and `list_alert_conditions` concern alerts. The other two are `list_change_events` and `list_available_new_relic_accounts`.

**Does it go beyond retrieval?**
It does. Claude can analyze deployment impact, golden metrics, transactions, logs and errors, and it can generate two kinds of report, one on alert insights and one on user impact. The connector's AI analysis tools carry their own requirement, which is the Advanced Compute add-on.

**What must be true before connecting?**
Three conditions apply apart from that add-on. The user needs a New Relic account. The organization needs MCP access enabled in its feature control manager, where the setting is on by default. The user's role needs MCP read permission.

**Where is the connector found?**
It is listed in the Claude marketplace under the name New Relic.